https://platform.claude.com/spending/rate-limits is the address of the Rate limits page in the Claude Console. An organization using Claude's web search tool can read its web search rate limit there. The page is also the starting point for raising that limit: a higher one is requested by contacting sales from it. This limit is worth knowing for the Message Batches API, which throttles web search requests for each organization.